The `agents` field in a Claude Code plugin's manifest, `.claude-plugin/plugin.json`, lists agent files to load, and it replaces the scan of the `agents/` folder. A file listed there gets a scoped name with no subfolder names in it:

```json
{
  "name": "my-plugin",
  "agents": "./custom/review/security.md"
}
```

This subagent loads as `my-plugin:security`. Neither `custom` nor `review` appears in the name, even though both are folders on the path.